`claude-sonnet-4-6`, `claude-sonnet-5`, `claude-sonnet-5-5` and `claude-sonnet-5-6` name the four Claude Sonnet models that are current and Active on the Claude API. Each has a context window of 1M tokens and can generate up to 128K output tokens. Those two numbers are identical to the limits of the current Claude Opus models, such as Claude Opus 5.6 and Claude Opus 4.8.